**Our prompts live in the repo today. What do we really gain by moving them into Managed Agents?**

In Managed Agents the prompt becomes a versioned resource on the server, so you can evaluate and promote it separately from your application code. With a prompt in the codebase, a change or a revert takes a PR, a CI run and a deployment. Server-side, you either run an update or change the version number in config.

There are four moves to learn. You create the agent with `agents.create`, which returns version 1. You update it with `agents.update`, which adds a new immutable version. You pin sessions to a version on `sessions.create`. And you re-pin, to promote a new version or roll back to an old one.